A backend engineer at a logistics company is tuning the requests his service sends to Claude. He wants to change one request setting and look at the result, and he wonders whether he has to write a throwaway script in case the testing tool leaves that setting out.

He can run the test in Playground, the tool in the Claude Console that used to be called Workbench. Playground supports every parameter of the Messages API, so whichever Messages API parameter he wants to change is covered there. He sets the parameter in Playground and runs the request. Each run shows the full SDK request along with the API response, which lets him check the request that was sent against the result that came back.